Which areas of operations would gain the most from collaborating with AI? What values or standards ought to govern the business's use of AI? Did talking with the AI reveal anything new about the company? Small business owners consider these three points during the reflection that follows the exercises in the opening lesson of Claude Academy's course "AI Fluency for small businesses".